How useful and how safe an AI system turns out to be depends on the people who work with it and on how thoughtfully they engage. Such systems have real power, but treating them as magical solutions is a mistake. This warning comes from "AI Fluency: Framework and Foundations", the Claude Academy course that teaches the AI Fluency Framework.